A clinic's supervising attorney has a student juggling a busy case. A filing date has just moved, the client wants a plain update, and someone must confirm next week's appointment and ask the client for pay stubs.

Three agents in the `legal-clinic` plugin of Anthropic's Claude for Legal match these tasks. Clinic Deadline Tracker (`/legal-clinic:deadlines`) adds, reports, updates and closes case deadlines, with malpractice-aware warnings. Case Status Summarizer (`/legal-clinic:status`) writes case status by audience: client, professor or court-ready. Client Letter Drafter (`/legal-clinic:client-letter`) handles routine client correspondence such as appointment confirmations, document requests and updates.

The student updates the date with the first, prepares a client version of the status with the second, and drafts the letter with the third. The supervising attorney reviews the drafts, since a lawyer takes professional responsibility for anything sent.